**Q: Which servers may I route to through a Claude Enterprise MCP tunnel? And does our login server need a route too?**

Point routes, the name-to-URL pairs in the tunnel stack's configuration, only at MCP servers that require OAuth. An MCP server without that requirement shouldn't get a route. The one other permitted target is the authorization server for those MCP servers, when sign-in needs it.

For OAuth sign-in through the tunnel, the authorization server needs its own route in either of two situations. The first is that it sits inside your network. The second is that it has a source-IP allowlist that blocks Anthropic. If your login server matches either description, add a route for it beside the routes for your MCP servers.